A new support technician at a travel agency is asked to trace what happens between a customer clicking Send and a reply appearing. The agency's chat runs on Claude with AWS Bedrock (Amazon Bedrock), where a typical message makes this round trip:

1. The customer submits a message through the web interface.
2. The agency's server receives the request containing that text.
3. The server uses the Bedrock client, its component for calling AWS Bedrock, to make a request.
4. The request includes the user message and a model ID, which names a model like Claude Haiku or Claude Sonnet.
5. The chosen model processes the request and generates text.
6. AWS Bedrock sends back an assistant message containing the generated response.
7. The server forwards this response to the customer's browser.

When a reply fails to appear, the technician can walk through these steps in order.